**The `betas` argument of `anthropic_beta_tunnels`**

`betas` is an optional List of String on the `anthropic_beta_tunnels` data source in the Anthropic Terraform provider (public beta). It holds values to send in the `anthropic-beta` header. These values are added to two others: `mcp-tunnels-2026-06-22`, which this data source always sends, and whatever the provider's own `betas` setting contains. Leaving the argument out does not remove `mcp-tunnels-2026-06-22` from the header.

```hcl
variable "extra_betas" {
  type = list(string)
}

data "anthropic_beta_tunnels" "all" {
  betas = var.extra_betas
}
```